**The beehiiv Connector for Claude: An Overview**

The Claude marketplace on claude.com carries a listing for a beehiiv connector, an integration that links a user's beehiiv workspace to Claude. The listing sums up its purpose in one line: "Connect your beehiiv workspace to draft, design, analyze, and more." A user installs it through the listing's "Add to Claude" button, which opens in a new tab.

According to the listing, Claude can plug directly into the workspace and has access to the user's entire beehiiv ecosystem. The examples it gives run from podcasts and automations to segments, products and monetization data. The listing says this access delivers deeper insights and more tactical support for the user's business, and it suggests using the connector to streamline operations.

That access takes the form of tools, the named operations that the connector makes available to Claude. Automations, one of the areas the listing names, show how a single area is split across several tools. Six tools carry the word "automation" in their names:

- `add_automation_step`
- `delete_automation_step`
- `delete_automation_trigger`
- `edit_automation_email_content`
- `get_automation`
- `get_automation_email_content`

The names refer to steps, triggers and email content as well as to the automation itself. Two of them begin with `get`, two with `delete`, one with `add` and one with `edit`, so the group covers both retrieving an automation and changing its parts.